**Truncated runs that still have a score**

*A few attempts in my Claude API eval hillclimb errored out, and others were cut off partway. The cut-off ones produced partial output, so I've been averaging them in on my custom results page. Correct?*

Take them out. Errored and truncated attempts are never included in the mean scores on a results page built in addition to `report.html`. They aren't hidden either: count them and print the counts beside the means. Compute the means the way the report builder does, per case over the status-ok reps (the repeated attempts that finished normally), then over cases, so your page agrees with `report.html`.